Forty thousand catalogue records at a public library network need subject tags, and the developer has a rough budget built from two numbers for Claude Sonnet 5.6: $2 per million input tokens and $10 per million output tokens. The finance officer asks whether that is the whole picture or whether other rates could change the total.

Those two numbers are base token prices. The complete Claude pricing is on the Pricing page of the Claude Platform docs, at https://platform.claude.com/docs/en/about-claude/pricing, and it includes batch discounts and prompt caching rates. The developer should take both from that page before finalizing the estimate. The price of a cache read differs by model, so the budget needs the figure for Claude Sonnet 5.6 specifically. Prices written as "/ MTok" are per million tokens.